**How can I tell whether `AWS default-chain credential resolve timed out` is Claude Code's fault or my AWS profile's?**

Test the profile outside Claude Code. In the same shell, with the same `AWS_PROFILE`, run:

```bash
aws sts get-caller-identity
```

If this command hangs too, the profile is what needs fixing. A `credential_process` command that prompts interactively is a common culprit.

Order matters as well. Finish any sign-in step before you start Claude Code, for example:

```bash
aws sso login --profile myprofile
```

The error itself means that the AWS default credential provider chain gave Claude Code no credentials within 60 seconds, so the request failed on your machine.